Sofia launches an interactive Claude Code session with `--add-dir` pointing at a shared folder on the office server. The session opens without complaint, yet the folder isn't among her working directories.

Claude Code v2.1.257 and later refuse network paths as working directories, and where the refusal shows depends on how the path was given. When it is passed at startup, with `--add-dir` or in the `permissions.additionalDirectories` setting, Claude Code starts without that directory. In an interactive session the message doesn't appear at startup, because it goes to the debug log with the other startup warnings. Running `/add-dir` with the path inside a session displays it:

```text
\\server\share is a network path, which cannot be added as a working directory.
```

Sofia can map the share to a drive letter and pass it at launch on Windows, or mount it at a local path on macOS or Linux.